**Q: I renewed my expired org sign-in with `claude auth login`, but Claude Code seems to have forgotten my gateway login too. Bug?**

That's expected. When a sign-in to an Enterprise Admin Console organization ends, Claude Code also drops your second sign-in: the one to your gateway or Amazon Bedrock proxy, or your in-app Google, Workforce Identity, or Entra ID sign-in.

To restore it, run `/login` inside Claude Code.

VS Code users take a different route when that second sign-in goes through the company's identity provider, Google, or Microsoft Entra ID. They run this in a terminal instead:

```bash
claude auth login --organization-gateway
```